Automation that comments through a GitHub App's bot account can trigger a Claude Approvals evaluation of a pull request. Any classifiers that run as a result are billed. On a fork's pull request, no classifier's answer counts until a maintainer, someone with write access, vouches for the commit, and a bot's comment doesn't supply that. The command that Approvals can accept from such a bot account is:

```
@claude approvals rerun
```